**What happens to my deployments if I retire the agent behind them? Does it matter whether I archive it or delete it?**

It does matter. In Claude Managed Agents (beta), the `deployment.archived` webhook fires when a deployment is archived directly, and also when it is archived because its agent was archived.

Deleting the agent works differently, and the result depends on whether the deployment has a schedule. A scheduled deployment gets archived at its next scheduled run, so the archival comes later than the deletion. A deployment with no schedule is not archived automatically at all, which means you should not wait for a `deployment.archived` event to follow from deleting its agent.